Finer-grained control over Claude-generated test cases is available variable by variable. For each variable in a prompt, Claude holds an understanding of the generation requirements, and a user who wants the generated test cases to come out differently can inspect that understanding and change it. Anthropic described this capability on July 9, 2024 as part of Evaluate, the prompt-testing feature of the Anthropic Console.